**Design note: container settings in the manual MCP tunnel compose file**

The manual Docker Compose install of MCP tunnels on Claude Platform (research preview) serves tunnels for which **Set up programmatic access** was left off, as well as local development and testing. It defines no `setup` service. The operator gets the token and domain from the Claude Console, produces certificates with `openssl`, and registers the certificate authority by hand.

Two services remain, `cloudflared` and `mcp-proxy`. Each image is pinned by SHA-256 digest, and both services carry this block:

```yaml
restart: unless-stopped
user: "65532:65532"
read_only: true
security_opt:
  - no-new-privileges:true
cap_drop:
  - ALL
stop_grace_period: 30s
logging:
  options:
    max-size: "10m"
    max-file: "3"
```

The containers therefore run as non-root on a read-only filesystem, with all Linux capabilities dropped and privilege escalation disabled.

The proxy receives its inputs through two read-only mounts:

```yaml
volumes:
  - ./config/mcp-proxy.yaml:/etc/mcp-gateway/config.yaml:ro
  - ./data:/data:ro
```

The mounted configuration has this form:

```yaml
listen_addr: ":8080"
log_level: info
tunnel_domain: abcd1234.tunnel.anthropic.com
tls:
  cert_file: /data/tls.crt
  key_file: /data/tls.key
routes:
  echo: http://hello-mcp:9000
```

The programmatic-access version of this file also sets `shutdown_timeout: 30s`.

One consequence of the non-root user is that the host-owned `data/tls.key` needs `chmod 644`, or UID 65532 cannot read it from the bind mount. This compose file is one reference approach, and adapting it to an organization's security requirements is the operator's responsibility.